**The `source` field of a plugin entry**

`source` on a plugin entry in a Claude Code `marketplace.json` says where Claude Code fetches that one plugin from. It takes one of two forms: a relative path string, or an object whose own `source` key names the type. The seven plugin source types are relative path, `github`, `url`, `git-subdir`, `npm`, `archive`, and `command`. The object form looks like this:

```json
"source": { "source": "github", "repo": "your-org/formatter" }
```